**Q: I thought Claude's Medidata integration was only for Intelligent Trials subscribers. We don't have that. Is there any point in connecting it?**

Yes. The subscription limit applies to the Site Ranking service only. The Medidata connector's other service, Platform Help, is available to all Medidata platform users.

Platform Help gives Claude access to Medidata's Knowledge Hub, which holds documentation and FAQs on Medidata's products. You can ask Claude how to use the various products in the Medidata platform, and you can combine the answers with your own internal documents and policies. For instance, you could ask how to import external lab data into Data Connect and have Claude relate the steps to your team's SOPs (standard operating procedures).